Key ownership and write behavior decide which 403 a memory call receives from inside a `limited` Claude Managed Agents cloud sandbox (beta). A memory store, memory or memory version request that makes a change, and is not failing over key ownership, gets a message opening with `Requests sent from a sandbox with restricted network access are not allowed to create, change or delete memory stores or memories.` Where the failure is due to a key belonging to another organization, the Claude API's message begins `This credential's organization is not allowed from this sandbox or network.` instead.